Python and Rust both switch on support for Claude Models on Google Cloud (Anthropic managed) as an option of the main `anthropic` package. A Rust developer runs two commands, one for the crate feature and one for `tokio`:

```bash
cargo add anthropic --features google-cloud
cargo add tokio --features macros,rt-multi-thread
```

A Python developer needs a single command that names the extra in brackets:

```bash
pip install -U "anthropic[google_cloud]"
```

The result is `google_cloud::Client` in Rust and `AnthropicGoogleCloud` in Python. The client is in beta in either language.